For a year, a real-estate listing rewriter sent Claude Opus 4.7 a minimal body: model, token limit, messages. After the model name changed to Claude Opus 5, the developer saw that the model now reasons before it rewrites, though nobody asked for that.

The default changed between versions. On Claude Opus 4.7 and Claude Opus 4.8, a Messages API request without a `thinking` field did no thinking. On Claude Opus 5 the same omission runs adaptive thinking, exactly as if the body held `"thinking": {"type": "adaptive"}`.

The developer can accept the new default with no edit. To get the earlier no-thinking behavior on Claude Opus 5, the body has to say so:

```json
"thinking": {"type": "disabled"}
```

Claude Opus 5 accepts that setting only at effort `high` or lower; with `xhigh` or `max` it returns a 400.